**Incident review: a file inventory job returned 400 errors**

*What happened.* A job that pages through every file stored with the Claude Files API began failing on its second request. An engineer had deleted `anthropic-beta: files-api-2025-04-14` from the shared HTTP headers after learning that the Files API is out of beta and needs no beta header.

*Cause.* The header selects the response shapes. While it was sent, lists came back as `{ data, has_more, first_id, last_id }` and the job advanced with `after_id`. Without it, lists come back as `{ data, next_page }`, and both `before_id` and `after_id` return a 400 error. The job still sent `after_id`, filled from the ID of the last item in `data`.

*Mitigation.* The team restored the header. Migration is optional: requests that send it keep working and keep receiving the beta shapes.

*Fix.* The team then migrated in one change:

1. It dropped the header, and its Python SDK services moved from `client.beta.files` to `client.files`. Staying on `client.beta.files` works only on SDK releases that no longer send the header; earlier releases add it even when no beta names are passed.
2. The loop now passes `next_page` back as the `page` query parameter. SDK auto-pagination helpers are the alternative, and a known set of files can be checked with up to 100 `ids[]` instead.
3. The inventory reads `expires_at`. This field is not returned with the header and is always present without it, where `null` marks a file with no expiration.

*Also noted.* The upload path needed no change. `Content-Type` on the uploaded file part, required under the beta header, is now optional, and the API detects the type when it is omitted.